An investor relations associate at a private fund faces a long questionnaire from a prospective investor. He would rather hand over the whole job than ask one question at a time, but he wants to see how the work gets done.

Anthropic's guide "The AI investment firm" says that Claude can take on longer tasks as an agent when someone gives it a goal. It gives two examples in its discussion of Claude and Claude Enterprise: a due-diligence questionnaire and the overnight earnings run. The associate states the goal, and Claude shows each step as it works across files and the browser, so he can follow what it is doing. According to the guide, Claude can also run tasks on a schedule, which suits work such as the overnight earnings run.